A GPL licensee cannot demand a license fee, royalty or other charge for the exercise of rights under the License. Nor can it start patent litigation, cross-claims and counterclaims included, alleging that making, using, selling, offering for sale or importing the licensed Program, or any part of it, infringes a patent claim. Both are examples of "further restrictions" on granted or affirmed rights, which are forbidden by section 10 of the GNU General Public License v3.0, the license that the anthropics/skills repository's THIRD_PARTY_NOTICES.md reproduces for FFmpeg 7.0.2.